MCP tunnels on Claude Platform, which connect a workspace to private Model Context Protocol servers, are a research preview on the Claude API. Access is requested at https://claude.com/form/mcp-tunnels. Anthropic provides them "as-is", without any uptime, support, or continuity commitment, and may modify or discontinue them at any time. The tunnels also depend on a third-party network provider, Cloudflare, which makes no availability commitment for the underlying transport.